The mechanical 80% of the lifecycle goes to agents, which leaves engineers free for cases that require judgment. Startups interviewed for an August 20, 2026 article showed this in two ways: tighter AI integration across the stages of their software development lifecycle (SDLC) than others had, and more agents purpose-built to handle recurring tasks from end to end. The article, "The Claude Code guide for startups," lists the idea as its second principle, "Automate the tedium."